Client code that expects a tool call's result to be the very next event can go wrong in some Claude Managed Agents sessions. The agent may be doing other work while the call runs, and the events of that work can arrive in the gap. The call's event types are the familiar ones, and neither the agent's tool-calling scripts nor their output appear in any event. This interleaved ordering comes from async tools, a beta feature.